Why does a web search declaration in Go work when it appears to say nothing? A developer who has written custom tools may expect to type a name, yet `&anthropic.WebSearchTool20260318Param{}` is all that the Anthropic Go SDK needs. The reason is that these structs declare `Name` and `Type` as `constant.*` types, which serialize properly when left at zero. Tool search does not share this convenience; its two params require an explicit `Type`.

```go
webSearch := &anthropic.WebSearchTool20260318Param{} // Name and Type left unset
```